Editing the values files changed nothing: days later, a language-school lesson planner's dormant sessions still hold all their files. The developer runs self-hosted Claude Managed Agents on Kubernetes and had set `dispatcher.retentionDays` back to the number recorded during a rollback.

That setting controls idle cleanup, which deletes a session's `/workspace` files after a set idle time, and the edit must be applied. From the archive of the release that is running, run the sandbox chart's `helm upgrade` once for each environment, with that environment's own Helm release name, namespace, and sandbox values file:

```bash
helm upgrade cma kubernetes/chart --namespace cma -f cma-values.yaml --wait
```

Copy the lesson files that matter before running it. Days with cleanup off count as idle time, so sessions past the limit can lose their files within minutes. Hold off while on 0.17.x or earlier, or until the usual idle limit has passed since a restore.